**Migration plan: moving an uploaded custom skill into the code base**

A team uploaded a `code-review` skill to its workspace and now wants it kept beside the code it describes. Claude Managed Agents (beta, header `managed-agents-2026-04-01`) supports this: when a session mounts a GitHub repository, the root `.claude/skills` directory is scanned at session start, and the skills in it become available with no upload and no entry in the agent's `skills` array.

**Step 1: confirm the environment.** The plan works for cloud sandboxes. Self-hosted sandboxes don't support GitHub repository resources, and Amazon Bedrock agents get skills from folders rather than from GitHub.

**Step 2: copy the skill unchanged.** Uploaded custom skills and repository skills share one `SKILL.md` format, so no rewrite is needed.

**Step 3: choose the destination carefully.** Commit the file as `.claude/skills/code-review/SKILL.md`, one directory below `.claude/skills`, and keep any scripts inside `code-review/`. Three near misses go undiscovered at session start:

- `skills/code-review/SKILL.md` falls outside `.claude`.
- `.claude/skills/SKILL.md` lacks a skill directory.
- `.claude/skills/tools/code-review/SKILL.md` is nested too deeply.

**Step 4: mount the repository.** In this Python SDK call, `client` is an `anthropic.Anthropic()` instance, and `agent` and `environment` were created earlier:

```python
session = client.beta.sessions.create(
    agent=agent.id,
    environment_id=environment.id,
    resources=[
        {
            "type": "github_repository",
            "url": "https://github.com/org/repo",
            "mount_path": "/workspace/repo",
            "authorization_token": "ghp_your_github_token",
        },
    ],
)
```

**Step 5: account for the new risk.** Once the skill lives in Git, anyone with the ability to commit can change what the agent is told, and the platform loads the result without reviewing it. Complete the move only if the repository is one you trust.